An interactive artifact, in a content-repurposing task on Claude.ai, is a single piece Claude builds to display every output in one place for review. A user can ask Claude to create this artifact first and, in the same prompt, request individual files for each format, so that the carousel, thread and emails also exist separately. The artifact's appearance can be directed too: attach screenshots and ask Claude to match the design style they show.